Priya is setting up a small trial of Claude for an accounting team and has decided on a single shared secret. Her Claude model is deployed in Microsoft Foundry, yet she has spent ten minutes clicking around the portal without finding the value to copy.

For Claude Desktop on 3P (third-party) with Microsoft Foundry, the API key is found on the deployment:

1. In the Microsoft Foundry portal, turn the **New Foundry** toggle on.
2. Go to **Build > Models**.
3. Open the Claude deployment.
4. Copy the **Key** from the **Details** tab.

She then places the key in the managed configuration as `inferenceFoundryApiKey`. This step applies only to the API-key approach. The key is a long-lived secret shared by the whole team, so it gives no per-user identity.